A meal-kit subscription company has run its Claude support chatbot for a month, and the operations lead asks the developer how much work it removes from staff and whether it is quicker than they are.

Two business-impact metrics answer those questions. Deflection rate is the percentage of customer inquiries that the chatbot handles successfully without human intervention. A typical target for a Claude support chatbot is 70–80 percent, depending on how complex the inquiries are. Average handle time (AHT) is the average time the chatbot takes to resolve an inquiry. Because AHT varies widely with the complexity of the issue, the goal is relative: generally aim for a lower figure than human agents achieve. The developer would report the share of inquiries resolved without staff, then set the bot's AHT beside the human team's.